**Q: I've done plenty of OAuth, so I have a refresh token, client ID and client secret ready. Where do they go on a Claude Managed Agents vault credential in Java, and are scopes a list?**

They belong in `BetaManagedAgentsMcpOAuthRefreshParams`, which the Anthropic Java SDK uses for the refresh settings of an MCP OAuth credential in a vault (the beta store for MCP server credentials). Scopes are written as one string, separated by spaces. The client secret goes to `clientSecretPostTokenEndpointAuth`.

```java
var refresh = BetaManagedAgentsMcpOAuthRefreshParams.builder()
    .tokenEndpoint("https://slack.com/api/oauth.v2.access")
    .clientId("1234567890.0987654321")
    .scope("channels:read chat:write")
    .refreshToken("xoxe-1-...")
    .clientSecretPostTokenEndpointAuth("abc123...")
    .build();
```

Pass the result to `.refresh(refresh)` on the `BetaManagedAgentsMcpOAuthCreateParams` builder when you create the credential. The example uses Slack's token endpoint and requests two scopes, `channels:read` and `chat:write`.